A security engineer at a pharmaceutical company was curious whether any Anthropic employee had opened material from his scientists' sessions. He had heard of Access Transparency records and planned to search them for the Claude Science desktop app.

That search won't answer his question, because Access Transparency records don't cover the Claude apps, and Claude Science is one of them. An absence of Claude Science entries therefore tells him nothing either way.

What does apply is Anthropic's rule for human review of model-call logs, published skills, and Compliance API transcripts: it requires a specific reason, is restricted to personnel whose role requires it, and is logged as the Data Processing Addendum describes. The desktop app itself has closed, with access ending on December 16, 2026 (January 8, 2027 for Enterprise).